**True or false: five statements about running Claude agents**

Decide before reading each answer. Measured figures come from Anthropic's internal tests and are directional.

**1. "After moving to message threads, we can drop `cache_control`."**
False. Message threads, a beta feature, stop the conversation from being resent while the thread lasts, and that shortens time to first token. The model still reads the entire conversation, so cost does not fall. `cache_control` stays on every request.

**2. "An agent loop that reads 71% of its input from the prompt cache should be investigated."**
True. A share under about 80% suggests something is breaking the cache. Across a full day of real traffic, the median loop read 84% from cache.

**3. "Only coding agents reach cache read shares in the nineties."**
False. The top 10% of loops read 94% or more, whether they were coding agents or not. Late in a task, a well-built loop pays full price on under 1% of its input.

**4. "With a test suite available, running every attempt at `high` effort is the cheapest route to a given pass rate."**
False. When tests or a verifier can check the output, run at `low` and send only the failures back through at `high`. Anthropic measured about 40% lower cost than all-`high`, with the pass rate unchanged. The method depends on having that check.

**5. "Raising `max_tokens` to 64,000 to fix truncation made each solved task more expensive."**
False. That value is the recommended fix for attempts that end with `stop_reason: max_tokens`. Just 7 of about 18,000 turns ran longer, and cost per solved task did not go up.